**Q: Why Claude on Google Cloud for Zapia?**

Anthropic's case study says BrainLogic, the startup behind the Latin American AI assistant Zapia, chose the pairing for what each side contributed. On the model side, the reasons were Claude's multilingual support and its advanced reasoning capabilities. On the infrastructure side, they were Google Cloud's scalability, flexibility and reliability. The case study presents the combination of the two as what made Claude on Google Cloud the right fit for BrainLogic's AI-driven platform, which serves consumers through messaging apps like WhatsApp.